Haiku 5.5, Sonnet 5, Sonnet 5.5, Opus 4.8, Opus 5 and Opus 5.5 are the six Claude models that every supporting platform lists for the browser and computer use SDK toolsets. The toolsets are beta Python and TypeScript classes that let Claude operate a web browser or a desktop through the Messages API. All six appear on the Claude API, both Google Cloud offerings, Amazon Bedrock, Claude Platform on AWS and both hosting forms of Microsoft Foundry, which makes them safe picks for a multi-platform application.